# Worked example: one federation rule, several workspaces, and Terraform

A CI pipeline runs the Anthropic Terraform provider on the Claude API with a federation profile. Its federation rule has `applies_to_all_workspaces` set to `true`. The organization has a default workspace and a staging workspace.

**Which workspace does the run act in?** A federation profile whose scope isn't solely `org:admin` acts in its rule's workspace. This rule covers every workspace, so the choice passes to the `workspace_id` setting in the profile file. The same would hold for a rule covering two or more workspaces. The team points the profile's setting at staging.

**Is the run pinned to staging?** Not yet. The provider takes its own `organization_id` and `workspace_id` arguments only from the provider block. The profile's settings of the same names, like the `ANTHROPIC_ORGANIZATION_ID` and `ANTHROPIC_WORKSPACE_ID` federation environment variables, belong to the credential. To have the workspace checked, the team adds the staging ID to the block:

```hcl
provider "anthropic" {
  organization_id = "00000000-0000-0000-0000-000000000000"
  workspace_id    = "wrkspc_00000000000000000000000"
}
```

**What about organization webhooks?** A second job uses a federation token whose only scope is `org:admin`. Unlike a login with only that scope, which has no workspace tie, this token is tied to a workspace, and the block's `workspace_id` can't pin it. Managing organization webhooks requires that workspace to be the organization's default one, so a token tied to staging won't do.

**Can the team shut the rule out of staging?** It destroys the `anthropic_federation_rule_workspace` resource for staging. That normally disables the rule in the workspace, but because `applies_to_all_workspaces` is `true`, this rule remains enabled in staging.